`comment` is `null` on every attestation that the Compliance API's Security posture endpoint returns, including attestations whose comment the Security posture page displays. The response's `comments_status` is one of two values. `not_enabled` means the endpoint does not return comments for the organization. `not_permitted` means the key holds neither `read:compliance_user_data` nor `read:org_audit`, which makes every `attested_by` (the person who attested) `null` as well. Seeing `not_enabled` beside a `null` `comment` does not show that the attestation has no comment.